A corrected engagement count is the number of times a marker appears in a Claude app's transcripts minus the number of times the prompt itself contains that marker. A marker is the sign that an instruction was acted on, such as a narration phrase or a plan-file write. The subtraction matters because static prompt text otherwise masquerades as engagement by the model. Use the corrected count, never the raw one, when judging which scaffold instructions are followed during a cost-reduction search.